A used-vinyl store has an agent reprice its stock on a timer each night. Last month the developer upgraded that agent to a newer Claude model and ticked the job off his list. A colleague reviewing the change asks whether the nightly run picked up the upgrade.

It did not. The timer is a scheduled deployment in Claude Managed Agents (beta), and a scheduled deployment keeps the old agent version after the agent is updated. The nightly runs therefore still use the earlier model. Once that model is retired, the next scheduled run fails and the deployment stops starting sessions, so the store would lose more than a single night of repricing.

The missing step is to move the deployment to the new agent version. He needs to finish it before the old model's retirement date, which Anthropic publishes on the Model deprecations page.